A stakeholder who should try a Claude Design prototype and inspect its measurements, but not alter it, needs "Can view" access. That level covers reading any element's spacing, size and colors by clicking it, and running clickable screens with Play. If the same person should also give feedback on particular elements, give them "Can comment" instead, which keeps the viewing abilities and lets them comment on what they click. Both levels are set through Share.